**Worked Example: Tracing a Two-Tool Conversation Through the Loop**

This trace follows the date example from the Claude Academy course on Claude with Google Cloud's Vertex AI. The Python loop below drives it. `chat` sends the history to Claude, `run_tools` stands for the code that executes the requested functions, and the two `add_` helpers append to the history. The stop check is pseudocode.

```python
def run_conversation(messages):
    while True:
        response = chat(messages)

        add_assistant_message(messages, response)

        # Pseudo code
        if response isn't asking for a tool:
            break

        tool_result_blocks = run_tools(response)
        add_user_message(messages, tool_result_blocks)

    return messages
```

At the start, `messages` contains the user's question: "What day is 103 days from today?"

**First pass.** Claude's response carries a ToolUse block, its way of requesting a tool, and the tool it names is `get_current_datetime`. The response goes into the history as an `assistant` message. A tool was requested, so the loop does not break. The developer's server calls the function and packages the output in a ToolResult block, which is appended as a `user` message.

**Second pass.** With the current date in the history, Claude still needs more information and requests `add_duration_to_datetime`. The same sequence follows: the response is stored under the `assistant` role, the server runs the function, and the result is stored under the `user` role before the next request goes out.

**Third pass.** Claude now has what it needs and gives the final answer. That response is appended as an `assistant` message like the earlier ones. It asks for no tool, so `break` ends the loop and `run_conversation` returns `messages`.

Across the three passes Claude made two tool requests, and both functions ran on the developer's server.